The Active Apps Notifier (AAN) is a Zoom in-meeting feature that shows which apps have real-time access to content. As the zoom-oauth skill of the partner-built Zoom plugin (anthropics/knowledge-work-plugins) describes it, AAN displays an icon and a tooltip. The display gives the app info, the type of content being accessed and the account that approved the app. Support covers Zoom client 5.6.7+ and Meeting SDK 5.9.0+.